Defenders who wanted to tell Anthropic what they had tried, what did and didn't work, and where support was still needed were invited to do so in Michael Moore's December 18, 2026 article "Seven security projects for defenders to start now." The article offered two ways to get in touch: reaching out to one's account team or writing to cyber-defenders@anthropic.com.